Updating a ZIP code buried in an illustrative `AnimalUnionParam` takes a nil check and one assignment. The Anthropic Go SDK hands back a pointer for a union's subproperty if that value exists, so a write through the pointer mutates the request value, and the nil guard covers the case where it is absent. The calls that supply the pointer are the union struct's accessor methods, here `GetOwner()` and `GetAddress()`.

```go
if address := animal.GetOwner().GetAddress(); address != nil {
	address.ZipCode = 94304 // mutate through the pointer
}
```